**Q: I assumed the freshness skill in the GSC Optimizer plugin only deals with finalized Search Console data. Is that correct?**

No, its scope is wider. The `gsc-api-freshness-windows` skill, in the GSC (Search Console) Optimizer - Automations.app plugin from the Claude marketplace, designs date windows and freshness metadata for three kinds of Google Search Console API results: final, recent and hourly. Final results are therefore just one of the three. The listing gives three situations in which to use the skill: when comparing reports, when detecting incomplete days, and when scheduling authorized incremental retrieval. An analyst trying to find which days in a report are incomplete, for example, has one of those listed cases.